**`name` on a federation issuer**

`name` is the slug identifier that an admin chooses for a Claude API federation issuer, which is an OIDC identity provider registered for workload identity federation. It consists of lowercase letters, digits and hyphens, has a length of 1 to 255 characters, and must be unique within the organization. Sending a name that is already taken to `POST /v1/organizations/federation_issuers` returns HTTP 409.

```json
"name": "github-actions"
```